**Can I let Gradle resolve the newest `anthropic-java` for our Bedrock service?** *I normally track the latest release.*

Not if you call Claude models numbered 4.6 or lower on Amazon Bedrock's `bedrock-runtime` endpoint. They don't support API version `2026-10-21`, the latest SDK's default, and can respond with a 400. Restrict both `com.anthropic` artifacts to 2.x, the last major version before that API version:

```groovy
implementation("com.anthropic:anthropic-java:2.+")
implementation("com.anthropic:anthropic-java-bedrock:2.+")
```

In Maven, the equivalent range for `anthropic-java` and `anthropic-java-bedrock` is `[2.0.0,3.0.0)`. To run Anthropic's example that lists available models, add AWS's Bedrock client, `software.amazon.awssdk:bedrock`, to the build too.